By default, a host missing from the sandbox allowlist is handled by Claude Code's permission mode, which may allow it, ask you, or refuse it, provided a setting like `allowManagedDomainsOnly` hasn't already refused it. You can replace that with an outright denial and no approval prompt. The denial covers sandboxed commands, while `WebFetch` and other in-process tools remain under their own permission rules. Switch `sandbox.network.strictAllowlist` from its default `false` to `true`:

```json
{"sandbox": {"network": {"strictAllowlist": true}}}
```